The Claude Compliance API's generated-file endpoints, one for metadata and one for content, serve files that tools produced in a chat. Their 404 `not_found_error` messages vary:

* Metadata endpoint: `Generated file not found`
* Content endpoint: `Generated file content not found` or `File content not found`
* Either endpoint: `File not found` or `Chat conversation not found`

Which message arrives depends on the endpoint called, the form of the ID and what is missing. The fix does not vary: use Get chat messages to look up the chat that the ID came from.